**Worked example: a VS Code session on Claude Code 2.1.332**

A developer opens the Claude panel in VS Code with Claude Code 2.1.332 installed and meets several of the release's changes in order.

She begins in Manage plugins, where each row now shows the installed version.

Next she dictates a long request by voice and pauses for 40 seconds to think. Dictation continues, because it now stops by itself only after 60 seconds without recognized speech or after 10 minutes. The earlier limits were 15 seconds and 2 minutes. Had her microphone stopped sending audio, or had the panel stayed hidden, dictation would have stopped and said why.

She is in Accept edits mode and switches to plan mode. A command comes up that no auto mode safety check can judge. Since she entered the plan from Accept edits, plan mode asks for her approval instead of refusing. The same holds for plans entered from Manual, and for the desktop app's Code tab.

Later Claude proposes an edit as a diff, and she closes the diff without accepting it. Version 2.1.332 shows a notification in more cases when closing a proposed diff leaves the edit unapplied.

Finally, with a self-paced `/loop` running, she restores the conversation from the side bar:

```
/rewind
```

The restore stops the loop, and the extension now gives a warning when that happens.